Comparing models for a bulk job that writes explanations for network-defense training exercises, a developer notices that Claude Mythos 5.2 has the same batch price as Claude Fable 5.2 and assumes either one can be dropped into the code.

Price is not the only condition. Claude Mythos 5.2, Claude Mythos 5.1 and Claude Mythos 5 are limited-access models: only organizations verified through Anthropic's verification programs can use them. The Cyber Verification Program is one such program. To request access, the organization applies to whichever program covers its use case.

Once verified, the company can use `claude-mythos-5-2` with the Message Batches API, the asynchronous way to submit many Messages requests, at $4 input and $20 output per million tokens. Until then, Claude Fable 5.2 (`claude-fable-5-2`) is listed at those same rates without the limited-availability label.